**Can't resolve `JsonSchemaLocalValidation`. Which package?**

*Claude tool use, Anthropic Java SDK.*

Import it from `com.anthropic.core`. It controls the local check that `addTool()` runs by default on the JSON schema derived from a tool class. The value `NO` goes in as the second argument of `addTool()`, one tool at a time, and leaves the check for that tool to the Claude API. Make sure `MessageCreateParams` is the beta class from `com.anthropic.models.beta.messages`, while `Model` comes from `com.anthropic.models.messages`:

```java
import com.anthropic.core.JsonSchemaLocalValidation;
import com.anthropic.models.beta.messages.MessageCreateParams;
import com.anthropic.models.messages.Model;

MessageCreateParams.Builder createParamsBuilder = MessageCreateParams.builder()
    .model(Model.CLAUDE_OPUS_5_6)
    .maxTokens(2048)
    .addTool(GetWeather.class, JsonSchemaLocalValidation.NO)
    .addUserMessage("What's the temperature in New York?");
```

Here `GetWeather` stands for your own tool class, declared as a top-level or `static` nested class.